After a meeting, a person can recount what happened aloud as the details return, let Claude keep track of the pieces, and request the decisions and action items in text later, because the conversation saves like any chat. This is a use of voice mode, in which you talk and Claude talks back. The same feature helps with an unsettled decision, a job offer or a business plan, since Claude follows everything said and asks questions that expose the gaps in your thinking.